**Q: `commonroom_query_analytics` returns "applies only to repAction metrics". Why?**

You have mixed the tool's two call shapes. The roi-attribution skill in the Common Room plugin describes them this way:

- Per-rep counts use metrics such as `metrics: ["recordsAddedToSep"]`, with no `repMetrics` or `sepDestinations` filters.
- Action counts and rows use `metrics: ["actions"]` or `["records"]` with `filters.repMetrics`, and optionally `sepDestinations`.

Combining the two produces that error. If you want per-rep counts, remove the `repMetrics` and `sepDestinations` filters. If you want action counts or rows, switch the metric to `["actions"]` or `["records"]` and keep the filters.